A statistician wants to know why one worker's output from the last round had no influence on the new questions. The place to look, in the math-proof plugin's siege skill, is the screening record. While planning round r (round 2 or later), the judge sub-agent writes `DIR/judge/screen_r{r-1}.md` in the run directory DIR, with one line per query of the previous round, in exactly one of these forms (k is the query number):

```
round{r-1}_q{k}: OK
round{r-1}_q{k}: DEGENERATE: one-line reason
```

DEGENERATE means that the file is not a genuine attempt at its query, and the judge then ignores it. A query whose status is no answer gets "DEGENERATE: no answer". A `.partial.md` file, left by a worker that was cut off, faces the same test as a finished file; being unfinished is not itself degenerate.